**Can one MCP server speak more than one protocol version?**

*I run a Model Context Protocol server, and the people connecting to it won't all upgrade their clients on the same day. Do I have to pick a single protocol version and cut off everyone else?*

You don't have to. Model Context Protocol (MCP) clients and servers **MAY** support multiple protocol versions simultaneously. That is a permission, not a requirement, so don't assume the other side supports more than one. In version `2026-07-28`, every request declares its own version and the server accepts or rejects each request independently. When a request names a version your server doesn't support, the server responds with an `UnsupportedProtocolVersionError` that lists the versions it does support.